# Decision guide: how much of a Claude Code run do you need to see?

Claude Code's non-interactive mode (`claude -p`) can expose a run at different levels of detail. Choose by what your program has to display.

**Live events as tokens are generated.** Combine `--output-format stream-json`, `--verbose` and `--include-partial-messages`. You receive one JSON event object per line, which suits a program that does its own parsing.

**Readable text only.** Keep those same flags and let jq discard everything except text deltas. The `-r` option drops the quotes and `-j` drops the newlines, so the output reads as flowing text:

```bash
claude -p "Write a poem" --output-format stream-json --verbose --include-partial-messages | \
  jq -rj 'select(.type == "stream_event" and .event.delta.type? == "text_delta") | .event.delta.text'
```

**A transcript of what each subagent wrote and thought.** Add `--forward-subagent-text` or use the `CLAUDE_CODE_FORWARD_SUBAGENT_TEXT` environment variable. Either one puts the text and thinking blocks of subagent runs into the stream, next to the tool blocks that are sent by default.

**A picture of nested delegation.** The same flag or variable makes Claude Code forward messages from subagents at any nesting depth. It covers those spawned with the Agent tool and those started as a forked skill, meaning a skill that runs in a subagent. Each nested run's messages name, in `parent_tool_use_id`, the Agent or Skill tool call that launched the run, and chaining those IDs yields the whole tree. Messages from subagents that a forked skill spawns, or from forked skills started inside a subagent or another forked skill, require Claude Code v2.1.275 or later.